A product manager at a recipe app is filling in the summary field for her agent's memory container. She was about to type an internal ticket number there and wonders who actually reads it.

The agent does. On the `anthropic_beta_memory_store` resource in the Anthropic Terraform provider, the optional `description` is free text of up to 1,024 characters that says what the memory store contains. When the store is attached to a session, that text is included in the agent's system prompt, so it should be worded to be useful to the agent. A ticket number would tell the agent little. The resource's own example shows a description written with the agent in mind:

```terraform
description = "Runbooks the agent reads before acting and extends with what it learns."
```